`openshell policy update` adds or removes a network rule on a single NVIDIA OpenShell sandbox. The Claude Managed Agents quickstart uses it to let `/usr/bin/curl` reach `example.com`, and later to take that rule out:

```sh
openshell policy update "$sandbox" \
  --rule-name example \
  --binary /usr/bin/curl \
  --add-endpoint example.com:443:read-only:rest:enforce
openshell policy update "$sandbox" --remove-rule example
```

The same rule can be written under `network_policies` in `policy.yaml`. Its YAML form has a `name`, an `endpoints` list with `host`, `port`, `protocol: rest`, `enforcement: enforce` and `access: read-only`, and a `binaries` list with `path: /usr/bin/curl`.